A text adventure game moves the player from a tavern into a royal court, and the narrator should now speak as a formal herald. The developer's workaround is to prefix every player message with a reminder of the new voice. With Claude Managed Agents, one `system.message` event carries that instruction instead, because its content applies to the accompanying turn and to all subsequent turns.

This event appends system-level context to a session already under way. It suits three kinds of mid-session change: a different persona, revised constraints, and runtime-fetched context that should shape behavior going forward. The herald is a persona change; a new rule for the court scene would be a revised constraint. The game sends the event to `POST /v1/sessions/{id}/events`. The agent's primary model must support it, as Claude Opus 4.8 and later do, and the agent's original `system` prompt is not replaced.